An engineering director, Aiko, copies ticket lists and chat threads into a conversation with Claude whenever she wants a summary of her team's sprint. The copying is tedious, and she would like Claude to read those systems itself. She also wants to know who decides what it can reach.

In Claude Cowork, connectors let Claude work directly with a user's systems, and Claude is more powerful when it does. The user adds a connector for each tool they want Claude to use, and the user controls the permissions and access.

For sprint retro prep, Aiko adds one connector for Linear, so Claude can read the closed cycle, and another for Slack, so it can pull the team and on-call channels. If she wants every page in the on-call rotation listed, she adds the optional PagerDuty connector as well.